Doppel, a platform that defends against phishing and other social engineering, gives everyone at the company access to Claude, and every team uses it in some way, according to Anthropic's case study. Sales uses Claude to turn a narrative into a technical document and to red-team an argument, meaning to probe it for weaknesses, before it reaches a customer. Marketing uses it to find keyword and content gaps in SEO data. Claude also answers product support questions in Slack.